`starting_date` switches the beta Claude API endpoint `GET /v1/organizations/analytics/projects` (Claude Enterprise, `read:analytics` scope) into rollup mode, which returns one row per entity aggregated over a whole range. The value is an inclusive UTC date in YYYY-MM-DD format, no earlier than 2026-01-01, and cannot be combined with `date`. Addable counters are summed across days. A distinct count is never summed where that could double-count; depending on the field, it is recomputed exactly over the window, approximate (typical error under 2%), null, or, for creation-event counts, an exact per-day sum.

```
GET /v1/organizations/analytics/projects?starting_date=2026-03-01
```